**Reusing one domain list across both web tools**

Copying a domain list from an agent's search tool to its fetch tool fails if any item has a path. Claude Managed Agents, which requires the `managed-agents-2026-04-01` beta header, permits a suffix like `example.com/blog` for search only, and even there the path may not contain a space or any of `? # $ , | ^ !`. For fetch, a value such as `example.com/*` is refused. One slash at the very end, as in `example.com/`, causes no trouble, since it is ignored. Path suffixes are therefore limited to the `web_search` entry and stay out of the `web_fetch` entry.